Hours or days of saved work, plus projects that would otherwise not have happened, were the benefits Anthropic claimed on August 28, 2026 for each of three internal workflows. One turned a Slack thread into customer-ready collateral, another consolidated Slack requests and issue reports, and the third handled marketing legal review. Anthropic cautioned that outcomes depend on the task, the connected tools and the setup. All three ran on Claude Tag, which brings Claude into chat tools like Slack.